Graham, office manager at a land conservation trust, has been staring at a blank document titled "AI rules" for two weeks. The trust bought Claude Team seats, has nothing in writing, and he assumes he must build a rulebook from zero. Having no written AI use policy yet is normal. For Claude Team and Enterprise accounts alike, a nonprofit should write something short first and treat it as a living document that gets revised over time. Graham also has a head start: the trust's existing confidentiality rules still apply, and the policy mostly says how they carry over to Claude. He can open the confidentiality rules staff already follow, state briefly how each applies to work in the organization's Claude account, and have leadership sign that short version.